XML headers, the opening and closing tags that wrap each section of a summary, make output from Claude Opus 5.6 easy to take apart in Anthropic's legal summarization example. A section arrives between a pair such as `<parties involved>` and `</parties involved>`, so a post-processing step can parse it out on its own. The approach yields structured summaries that all follow the same pattern and can be adapted to a particular use case.